The `Authorization` header authenticates direct HTTP requests that call Claude through the Claude API. Its value is the word `Bearer` followed by a token:

```
Authorization: Bearer <token>
```

Either kind of credential can fill `<token>`: an access token or a Developer API key. The header is required, with one exception. A request that sets `x-api-key`, the legacy fallback header for a Developer API key, may omit it.